**We're planning browser support for a Zoom Video SDK web app. Do all features share the same minimum versions, and what about Safari?**

The minimums differ by feature, and Safari has the most limits. According to the video-sdk/web skill in the partner-built Zoom plugin from Anthropic's knowledge-work-plugins repository, the Zoom Video SDK for Web supports video and audio on Chrome 80+, Firefox 75+, Safari 14+ and Edge 80+. Screen share keeps the same Chrome, Firefox and Edge minimums but needs Safari 15+, and the skill's Safari notes add that screen sharing requires macOS 15+. Virtual background works on Chrome 80+ and Edge 80+, raises the Firefox minimum to 90+, and is not supported in Safari.